**The metrics store wants running totals**

Wei connected Claude Code to her company's metrics backend, and the counters look wrong. The backend's setup notes say that it expects running totals instead of the change since the last report.

In OpenTelemetry this choice is called temporality. Claude Code exports metrics with `delta` temporality by default, and `OTEL_EXPORTER_OTLP_METRICS_TEMPORALITY_PREFERENCE` changes it. The variable takes `delta` or `cumulative`, and `cumulative` is for backends that expect cumulative temporality, as Wei's does:

```bash
export CLAUDE_CODE_ENABLE_TELEMETRY=1
export OTEL_METRICS_EXPORTER=otlp
export OTEL_EXPORTER_OTLP_METRICS_TEMPORALITY_PREFERENCE=cumulative
claude
```

She can check the result with `claude_code.session.count`, the metric that Claude Code emits when a session starts. A team whose backend works with delta values can leave the variable unset.